# The attribution block and auto mode requests in Claude Code

Claude Code places an attribution block at the start of the system prompt. The block carries two things: the client version and a prompt fingerprint. Setting the environment variable `CLAUDE_CODE_ATTRIBUTION_HEADER` to `0` omits it. On a direct connection to the Anthropic API, caching is unaffected whether the block is present or absent.

Older versions are a different case. Before v2.1.181, the block included a per-request token on custom base URLs and on Microsoft Foundry connections. Anyone still on those versions should set the variable to `0` in three situations: their LLM gateway caches on the request body, their gateway forwards requests to a third-party provider, or they connect to Microsoft Foundry directly.

The `0` has an exception involving auto mode, the mode in which Claude Code sends classifier requests. In some direct-connection setups, Claude Code keeps the attribution block on those classifier requests even when the variable is `0`.

Two further variables shape auto mode traffic. `CLAUDE_CODE_AUTO_MODE_MODEL`, which requires v2.1.302 or later, selects the model for the classifier requests. It expects a full model ID such as `claude-sonnet-4-6`, and there are cases where Claude Code ignores it.

`CLAUDE_CODE_AUTO_MODE_SERVER` decides whether Claude Code asks the server to review auto mode actions, and `0` stops it from asking. The variable requires v2.1.271 or later, and the minimum rises to v2.1.281 on a direct connection to the Anthropic API. The opt-out also has an end date: from February 16, 2027, Claude Code v2.1.345 or later ignores the `0` outside cloud sessions.